**Hot retry loops under shared quota**

A hot retry loop is retry logic that lacks jittered backoff. It becomes a hazard in an eval runner for a Claude-powered app when two other things are true: concurrency is at its maximum, and the quota is shared with other users. Under those conditions, someone else's burst of traffic is converted into zero scores in your eval results. For hill-climbing, which compares scores between rounds, maximum concurrency is advised only when retries back off with jitter.